**Chatting with my ops lead about `self_hosted` environments in Claude Managed Agents, and she asked what she'd actually be running and setting up. What should I tell her?**

Tell her about the prebuilt workers. In the Managed Agents beta, these workers are what drive a `self_hosted` environment. There are four areas she'll want to get familiar with:

- CLI flags for `ant beta:worker`
- environment variables
- filesystem paths
- SDK helper options

A related detail applies to `self_hosted` sessions only: your integration is responsible for providing `agent_toolset` results, which travel as `user.tool_result` events. The SDK helpers and the CLI take care of that automatically, so using them spares you from sending those results yourself.